# Code review: an async tool loop that also uses server tools

The loop below, in language-neutral pseudocode, drives the Claude Messages API with async tools plus server tools and the MCP connector. "Late results" are results for earlier async calls that finished since the last request.

```text
response = send(messages)
append response to messages
append one user message to messages, holding:
    results for the response's tool_use blocks
    ready late results
    queued user text
```

**Comment 1: detect unfinished calls.** The loop never checks for a `server_tool_use` or `mcp_tool_use` block that lacks a result, that is, one whose `id` no later block in the response uses as `tool_use_id`. The API runs such a call on the following request. When one is present, branch on `stop_reason`.

**Comment 2: `pause_turn` takes no `user` message.** Return the paused response with nothing from the user after it. The late results should stay queued until after the next response that isn't paused. A test won't necessarily catch this mistake through an error, because the API accepts a late result here. Claude, however, might take it for text in the other tool's output, tell the user, and wait.

**Comment 3: don't append every response.** With an unfinished call and a `stop_reason` that is neither `pause_turn` nor `tool_use`, for example `max_tokens`, the response must be left out of `messages`.

**Comment 4: gate the user text.** As long as a server tool call, an MCP connector call, or a run of Claude's code is unfinished, only `tool_result` blocks are allowed in the `user` message. Release the queued text after a response that leaves none of them unfinished.